**Q: Is it true that one of Anthropic's legal plugins for Claude can draft an AI policy, and another deals with DMCA takedowns?**

Both are true. The AI Governance Legal plugin can draft a starting AI policy. It also triages AI use cases against the organization's governance tiers, runs impact assessments and reviews vendor AI terms. DMCA takedowns fall to the IP Legal plugin, which handles open-source compliance as well. IP Legal's other tasks are trademark clearance, freedom-to-operate triage, drafting and responding to cease-and-desist letters, and screening invention disclosures. These two are part of the 12 practice-area plugins in Anthropic's "Claude for the legal industry" release, where each plugin is built around a specific legal role.